A developer running a recipe-import app switched from Claude Haiku 4.5 to Claude Haiku 5.5 and noticed that the same pasted blog posts now report far more tokens, the units in which the model counts text. Her parsing code still works, so she suspects a bug in her logging.

The logging is correct. Claude Haiku 5.5 uses the same tokenizer as Claude 4.7 and later models, and a tokenizer is the component that splits text into tokens. With it, identical input text comes out at approximately 30 percent more tokens than on Claude Haiku 4.5. That number is an approximation, since the exact increase depends on the content, and her recipes may land above or below it.

Her Messages API parsing needs no change on account of the tokenizer: requests, responses and streaming events keep the same shape. What shifts is anything that she measures or budgets in tokens.